**Operating characteristics of interleaved thinking on Claude Platform**

Interleaved thinking lets Claude reason about a tool's result before it calls another tool or answers. Without it, thinking happens once, when the turn begins. With it, a single turn can hold several rounds of thinking, placed between tool results. That placement has consequences for billing, output limits and caching.

Billing comes first. A round of thinking counts as output, and afterward it counts as input for the rest of the turn. A cost estimate for a task with many tool calls has to include both charges.

Output limits behave differently from what a developer might assume. The Messages API parameter `max_tokens` governs one request, and a tool loop is made of many requests. The parameter therefore places no bound on the loop as a whole. A task budget operates at the scale of the turn: it gives Claude a target for that turn.

Caching is affected because more thinking blocks now sit among the tool results. When one of those blocks is dropped or cleared, a larger portion of the cache is invalidated.

Availability depends on the model. On select models the feature is available, and on others it is in beta. Claude Opus 5.6 on the Claude API is an example of the first group, while Claude Opus 4.5 and Claude Haiku 4.5 make up the second.

For data handling, interleaved thinking is eligible for zero data retention, with restrictions that apply to Covered Models, and it is eligible for HIPAA readiness. The applicable endpoint is `/v1/messages`.